`output_config.format` replaces `output_format` when structured outputs move to Claude Opus 5.6 from Claude Opus 4.5 or 4.1. Ruby writes it `output_config.format_`, Java and PHP `outputConfig.format`, and C# and Go `OutputConfig.Format`. Schema work covers more models: Claude Opus 5.5, 5, 4.8, 4.7, 4.6, 4.5, 4.1, Claude Sonnet 5.5, and Claude Sonnet 5. From those, handle output that fails your schema if you use structured outputs or strict tools, and remove nonstandard keywords such as `nullable`.